**Q: I lead a group with work spread over a bunch of channels. With Claude Tag, do I have to babysit one request, wait for it to finish, then prompt for the next?**

A: You don't. With Claude Tag, Claude can run independently across multiple channels and have several tasks going at once. It does work that used to require repeated prompts from you. Once Claude is in several channels with several tasks running, you can delegate and steer at the level of a team instead of one task at a time. The recommended way to get there is gradual: give Claude larger pieces of work as you verify more of what it produces and come to trust it.